**We have pre- and post-test scores plus last year's numbers, and I can't decide which results to lead with. Does Claude choose, and how does it display them in an impact report?**

Claude identifies your strongest metrics from the data you upload and presents them visually in the report's Outcomes & Impact section, the data-driven part devoted to participant results. That section uses tables and charts and includes three kinds of comparison: before/after results, year-over-year growth, and achievement against goals. Your pre- and post-test scores suit the before/after view, while last year's figures support the year-over-year view. Cross-check the critical numbers against your source records before the report goes to funders.